The seo-ai-visibility skill in Anthropic's small-business plugin gives Claude an instruction to follow before any drafting starts: read the shared voice profile before writing anything in the business owner's name. The skill's content rewrite guide states the reason directly: "A page that sounds like a marketing agency wrote it is the exact thing the owner is trying to avoid."